Keeping a profile name for setup work while still passing Claude Code its untouched command takes two lines in a corporate launcher: one assignment and one `shift 2`. The assignment comes first, since the shift removes both the flag and the name from the argument list.

```bash
#!/bin/sh
if [ "$1" = "--profile" ]; then
  profile="$2"
  shift 2
fi
# Your organization's setup for "$profile".
exec "$@"
```

The script matches the value `/opt/corp/launcher --profile cc` in `CLAUDE_CODE_PROCESS_WRAPPER`, a variable that Claude Code applies from v2.1.208 and ignores on Windows.